**`ant` CLI versions for Claude Models on Google Cloud (Anthropic managed)**

`ant`, Anthropic's command-line tool, should be on its latest release, 1.43.0 or later, when it is used with Claude Models on Google Cloud (Anthropic managed); `ant apply` has a version requirement of its own. Releases before 1.39.0 ignore the Google Cloud settings, such as the project and workspace ID, and may send their requests to the Claude API instead.